To confirm that a self-hosted Claude Managed Agents server contacts nothing unexpected, work in two steps. First, map each type of destination that the server is limited to (the inference provider that answers model calls, the database, allowed MCP servers and the rest) to the actual hosts in your deployment. Second, look for any other host in the log of your firewall or egress proxy.